**Sessions saved on a model that isn't listed**

A session or scheduled task in Claude Desktop may have been saved on a model that is absent from the deployment's model list. For third-party (3P) deployments, v5.1231.0 settled on 2026-11-10 what happens in that case: the work runs on the default model. That default is whichever entry comes first in `inferenceModels`.